**A teammate told me effort defaults to `high` on all the Opus models. True?**

That holds for Claude Opus 5, whose default effort is `high`. It doesn't hold for Claude Opus 5.5, Claude Opus 5.6 or Claude Sonnet 5.6, where the default is `medium`. On those three models thinking is always on, and `output_config.effort` is the Claude API setting that controls how deep the thinking goes. To get `high` there, ask for it explicitly, as in this Python call:

```python
response = client.messages.create(
    model="claude-opus-5-6",
    max_tokens=16000,
    output_config={"effort": "high"},
    messages=[{"role": "user", "content": "Review this algorithm for edge cases."}]
)
```

Without the `output_config` line, this Claude Opus 5.6 request would run at `medium`.